**Why Claude reads some links immediately and asks about others**

If Claude reads one page without comment and then stops to ask about the next link, you are seeing the web fetch prompt in Cowork. For tasks running on your own computer, certain links are fetched with no question, while every remaining link needs your answer first. Some accounts don't have this prompt. The description fits the latest Claude Desktop version, so an older version or a Cowork task in the cloud may behave another way.